**Q: "Remote sessions" in the Claude Compliance API: what are they, and how do I list them?**

In the Claude Compliance API, a remote session is a Cowork session that runs in an Anthropic-managed cloud environment. To list remote sessions, call:

```
GET /v1/compliance/apps/sessions/remote
```

The list covers remote sessions across the organizations that the API key may read. Local sessions, the other kind handled under `/v1/compliance/apps/sessions`, have their own list endpoint at `GET /v1/compliance/apps/sessions/local`, which is scoped in the same way to the organizations the key may read.